**Q: I've spent ages tuning a few agents in Claude Managed Agents and would love for workflow runs to reuse them. Is that possible, and how many can I include?**

It is. A workflow run is the background execution of a program your agent writes to run many agents in phases. To make existing agents available to it, list them under `workflows` in the `multiagent_20261001` block:

```
workflows: {"type": "enabled", "predefined_agents": [...]}
```

The list holds up to 20 entries. They use the same entry forms as the roster, `subagents.predefined_agents`, so what you write in one list works in the other. Listing an agent only in the roster isn't enough, because a run doesn't use the roster. This applies to Managed Agents (beta) outside Amazon Bedrock, which accepts only the `coordinator` type.